Hosts, services, service dependencies and dashboards in Datadog each have a listed tool for use from Claude, and all four names begin with `search_datadog_`:

```
search_datadog_hosts
search_datadog_services
search_datadog_service_dependencies
search_datadog_dashboards
```

Services and service dependencies have separate tools. The integration providing them is the Datadog connector on Claude's marketplace, which lets users investigate Datadog telemetry in natural language.